What should an AI security server do when a label read reports success yet names nothing? In the beta file checks of Claude Enterprise Inference hooks, it should apply the organization's policy for unlabeled files. A partly filled result calls for care as well, because the file may bear one of the organization's Microsoft Purview labels even though no listed entry matches. Both cases come from the same property of the file frame: under the `found` answer in `sensitivity_labels.type`, the `labels` list can be empty or incomplete.